# Widened, narrowed, restored: comparing behavior changes in Claude Code 2.1.330

The behavior changes in version 2.1.330 of Claude Code, Anthropic's agentic coding tool, do not all move in one direction.

| Direction | Feature | Behavior in 2.1.330 |
|---|---|---|
| Widened | Recurring scheduled tasks and `/loop` | They run up to 30 days instead of 7 while their session keeps running, and they say when they end. |
| Widened | `spawn-runner` hooks on the self-hosted runner | They start while earlier ones still run, up to `--hook-concurrency` per orchestrator, which defaults to 4. |
| Widened | `model` field of prompt hooks | It accepts aliases such as `haiku` or `sonnet`. |
| Narrowed | Name entries in `deniedMcpServers` | They hide only the named claude.ai connector, not others at its URL. |
| Narrowed | Skills run with a `model` setting | They leave subagents, forks, compaction and `/recap` on the session's model. |
| Narrowed | A checkout hook exiting with status 108 | Self-hosted runners stop the session's start at once, without trying other runners. |
| Restored | Automatic retry when `max_tokens` exceeds a model's or gateway's limit | Its removal in 2.1.329 was reverted. |

Several rows carry conditions. Tasks created before this release keep the old limit and still end at 7 days. Hooks that can't run beside another need `--hook-concurrency` set to 1. Blocking every connector at a URL calls for denying that exact URL. The rule for skills does not cover `context: fork` skills.